The Decision Tree Navigation skill of Anthropic's bio-research plugin names three common failure modes in moving between Level 1 (doing the work) and Level 2 (strategic evaluation). "Stuck in Level 1" means troubleshooting endlessly without reassessing the plan. "Only Level 2" describes a brilliant strategist who never rolls up their sleeves. "No rhythm" means switching between the levels randomly instead of deliberately.